Lena counted five tool calls in her log for the prompt "Fix the failing tests in auth.ts" and concluded that her agent had made five passes plus an answer. Her count was off, because one pass can hold several calls.

In the Claude Agent SDK (Python and TypeScript), a turn is one pass through the agent loop. An example session for that prompt takes four:

1. Claude calls `Bash` to run `npm test`, which reports three failures.
2. Claude calls `Read` on `auth.ts` and `auth.test.ts`.
3. Claude calls `Edit` to fix `auth.ts`, then `Bash` to re-run `npm test`.
4. Claude gives a text-only response with no tool calls.

The SDK yields an `AssistantMessage` for each call, so counting those messages overstates the number of turns. The session has three turns with tool calls and one final text turn.